**Q: Ran `/clear` in a Code session by mistake, then restarted Claude Desktop. Are my earlier messages gone for good?**

You can bring them back if you're on a version with Undo clear. Claude Desktop v19.9903.0 (2026-12-10) added two actions to Code sessions, Undo clear and Redo clear, which bring back messages from before a `/clear`. They also work after a restart, so having restarted the app doesn't rule out recovery. Go to the Code session where you ran `/clear` and use Undo clear. If you can't find either action, check your app version, because they arrived with v19.9903.0.